Values in `agent_with_overrides`, the per-session override form of the `agent` parameter in Claude Managed Agents, never merge with the stored agent's configuration. Each value supplied replaces the agent's value in full. For `tools`, this means the override has to list every tool the session should have. A list containing only the additions leaves the session with only those additions.